The Upwork plugin's listing in the Claude marketplace divides the work between Claude and Upwork in one sentence: "Claude handles the drafting and matching, while hiring, contracts, and payments stay on Upwork." By that account, Claude's part is drafting and matching, and three things remain on the Upwork side, namely hiring, contracts and payments.